**Stepping through Claude API list results one page at a time in Python**

When a loop across all pages is too coarse, the Anthropic Python SDK allows more granular control through the page object. Check for a further page with `.has_next_page()`, inspect the details for fetching it with `.next_page_info()`, and retrieve it with `.get_next_page()`. The async version below awaits the list call and the fetch. Synchronous code drops `await`.

```python
import asyncio
from anthropic import AsyncAnthropic

client = AsyncAnthropic()


async def main() -> None:
    first_page = await client.messages.batches.list(limit=20)
    if first_page.has_next_page():
        print(first_page.next_page_info())
        next_page = await first_page.get_next_page()
        print(len(next_page.data))


asyncio.run(main())
```